**Q: Sizing buffers for raw Zoom video on Windows. A 1080p frame is about 3 MB uncompressed, right?**

Yes. According to the Zoom plugin's raw video capture guide for the Windows Meeting SDK, one raw YUV420 frame takes 3.11 MB at 1080p (1920x1080) and 1.38 MB at 720p (1280x720). YUV420 stores a full-resolution brightness plane plus two quarter-resolution color planes, so a frame occupies `width * height * 1.5` bytes.

At 30 fps those sizes come to about 93 MB/sec for 1080p and about 41 MB/sec for 720p. For high performance, the guide recommends buffering the frames and processing them on separate threads.